A math department chair receiving several answer guides from her team wants to know where to look for each kind of information without rereading every page. Guides made with the `k12-check-for-understanding` skill from Anthropic's `anthropics/k12-teacher-skills` repository follow one teacher-facing template in a set order:

1. The heading, `CFU: [Topic/Concept] — Teacher Guide`.
2. The meta block, a grid of labels and values such as Standard and Grade.
3. The Focus callout.
4. The "Progression & coherence context" callout.
5. Each item, repeated from the student file, with its "Correct answer & interpretation guide".
6. A closing box, "What to look for across responses".

Context about the mathematics comes first, item-level answers fill the middle, and class-wide patterns come last. For one question's answer she goes to that item's block; for patterns across students she goes to the end.